**I expected the customer's ticket and my classification instructions to travel as separate messages. How does Anthropic's ticket routing example lay them out?**

They go together in one message. The Python example builds a single string, `classification_prompt`, as an f-string that holds the instructions, the valid intent labels and the few-shot examples, with the ticket text inserted between `<request>` tags as `<request>{ticket_contents}</request>`. That complete string becomes the content of one message with the `user` role:

```python
message = client.messages.create(
    model=DEFAULT_MODEL,
    max_tokens=2048,
    output_config={"effort": "low"},
    messages=[{"role": "user", "content": classification_prompt}],
)
```

The `messages` list therefore has exactly one entry per ticket. `DEFAULT_MODEL` is `"claude-haiku-5-5"`, and `client` comes from `anthropic.Anthropic()`.